**Which beta header do I need for memory on my own hosts?**

A developer who runs agent sessions on a self-hosted environment and wants those sessions to use memory stores works with Claude Managed Agents on the Claude API. Picking a different model does not take the feature out of beta, because it is in beta for all of them. As an experimental capability that is not yet part of the standard API, it needs a beta header, and the required value is `managed-agents-2026-04-01`.